Three times this month, Beatrix has typed the same fix into a chat: the billing API calls the user ID `accountId`, not `user_id`. She keeps the sentence in a sticky note so she can paste it faster.

The correction has a better home in the Agent Skill her team already uses for billing work. When an agent makes a mistake that someone has to correct, that correction should be added to the skill's gotchas section, the list in the `SKILL.md` instruction file of environment-specific facts that defy reasonable assumptions. This is one of the most direct ways to improve a skill iteratively. Beatrix adds the entry:

```markdown
- The user ID is `user_id` in the database, `uid` in the auth service,
  and `accountId` in the billing API. All three refer to the same value.
```